**Q: To get rid of a hookify rule for good, I just remove its file, yes?**

Yes. In the hookify plugin from Anthropic's claude-plugins-official repository, each rule is a markdown file ending in `.local.md`, and deleting that file deletes the rule. For a rule stored as `hookify.my-rule.local.md` in the `.claude/` directory, the command is:

```bash
rm .claude/hookify.my-rule.local.md
```

To view all rules, run the plugin's list command:

```
/hookify:list
```

Deletion differs from a temporary pause, which keeps the file and sets `enabled: false` in its frontmatter.